**Before I let it run: what command does the `setup` container execute in a Docker Compose MCP tunnel for Claude Enterprise, and what can it see on disk?**

It runs `init` through the `/setup` entrypoint, taking the tunnel ID and domain from your `.env` file:

```yaml
    command:
      - init
      - --api-url=https://api.anthropic.com
      - --output=dir:/data
      - --transport=relay
      - --tunnel-id=${TUNNEL_ID:?}
      - --tunnel-domain=${TUNNEL_DOMAIN:?}
      - --skip-token
      - --register-ca
    volumes:
      - ./data:/data
```

On disk, `setup` gets the entire `./data` directory at `/data`, and no other service does: `mcp-proxy` and `tunnel-client` mount individual files. When the setup component adds the certificate authority with an Owner's setup token, it uses the tunnel certificate API, which is in beta.